**Q: What number checks does the earnings-reviewer plugin expect before an earnings update goes out?**

The earnings-analysis skill, part of the earnings-reviewer plugin in Anthropic's anthropics/financial-services GitHub repository, includes a best-practices reference with an accuracy checklist. Under "Numerical Accuracy" it lists five items for an earnings update report. The numbers must match the company's reported results exactly. The math must check out in all calculations. Changes to estimates must be calculated correctly, and the valuation math must be accurate. Finally, the charts must match the text descriptions, so a figure and the paragraph that discusses it have to tell the same story.